**`invalid_request_error` and the `"updates"` display value**

A 400 `invalid_request_error` is what the Claude API returns when a request sets thinking `display: "updates"` but omits the beta `thinking-display-updates-2026-08-18`. The `"updates"` value asks for the text of progress updates, the notes that supported models such as Claude Mythos 5.2 write between tool calls, and the feature is in beta. The error is identical to the one for a `display` value the API does not know, so a correctly spelled value still fails when the beta is absent.